**Missing versus malformed front matter in a directory plugin**

The Claude plugin directory treats absence more lightly than malformation in skill, command, and agent files. Leaving out the YAML front matter, or leaving out its description, yields a warning. YAML that fails to parse blocks the plugin, and so does a description that isn't text, such as a list. These component checks confirm that Claude Code can load each file. To pass cleanly, write valid YAML and supply one text value for `description`.